**Choosing which models developers see in Claude Code**

An organization may want to decide for itself which models appear when a developer types `/model` in Claude Code, the command that shows the list of models. Claude Code supports this by letting the organization supply a curated set of models, arranged in order and carrying labels. Developers then find that set in the model list. The setting that does this curation is named `modelPicker`.